A ferry operator's deploy script sometimes times out while saving the timetable agent's settings, so it resends the same request. The developer has begun writing a comparison step to avoid cluttering the change history with duplicates.

That step isn't needed for Claude Managed Agents (beta), where an agent is a versioned configuration. Updates have no-op detection. If an update produces no change relative to the current version, no new version is created and the existing version is returned. A resend that matches what is already stored therefore adds nothing to the history.

One caution concerns the optional `version` field. When supplied, it must match the agent's current version, or the request returns a 409 even if the sent fields already equal the stored values. A retry with a stale `version` should reread the agent first. Omitting `version` applies the update unconditionally.